**Two keys and one kind of ID in the Plugins API**

Administrators who automate plugin management for a Claude Enterprise organization meet two things called a key, and they do unrelated jobs.

The first is the Enterprise Admin API key, which every Plugins API endpoint requires. The organization's primary owner creates it and gives it scopes. `GET` endpoints accept `read:plugins`, `POST` and `DELETE` endpoints accept `write:plugins`, and some endpoints accept other scopes too.

The second is the customer-managed encryption key, which matters only to organizations that use one. It protects stored content. Each plugin version's files are encrypted with it, and so are five version fields: `components`, `description`, `display_name`, `manifest_version`, and `release_notes`.

Installation settings show how the two keys differ in practice. An installation setting controls who can use an organization-owned plugin, either across the whole organization or for a single group. A group is named by its `rbac_group_` ID, which comes from the group endpoints of user management. A script therefore looks the group up there first and then calls `POST /v1/organizations/plugins/{plugin_id}/installation_settings/{target}`.

That call needs an Admin API key with a suitable scope. It does not stop working when the encryption key is unavailable, because installation settings work normally during such an outage. An administrator can still read them, set them, and remove them with `DELETE` on the same path, even while uploads and archive downloads fail with `400` and `cmek_key_disabled` or `cmek_key_network_blocked`.